`QUERY`, `SMART_SUMMARY` and `SMART_RECORDING` are the three constants that identify AI Companion features in the Zoom Meeting SDK, as listed in the AI Companion reference of the partner-built Zoom plugin for Claude. `QUERY` stands for asking AI Companion questions during the meeting. `SMART_SUMMARY` is the feature that auto-generates a meeting summary, and `SMART_RECORDING` highlights key moments in the recording. On Android, a constant is passed to the AI Companion controller (`aiController`) like this:

```java
boolean hasSummary = aiController.isFeatureAvailable(AICompanionFeature.SMART_SUMMARY);
```